A job title that "looks managerial" is no reason to drop a concern that a salaried, no-overtime worker was wrongly classified as exempt, since such claims rest on the premise that titles lie. The real test of duties and salary is therefore handed to `/employment-legal:wage-hour-qa` before the dismissal happens. Claude also gives the state's approximate exempt salary threshold, marked `[model knowledge — verify]`. These are the instructions that the termination-review skill in Anthropic's employment-legal plugin gives Claude once its exempt misclassification flag has fired.